**The `[1m]` variant of Opus 4.6 and Sonnet 4.6 on Bedrock**

`[1m]` is the model variant that gives Opus 4.6 and Sonnet 4.6 the 1M token context window in Claude Code on the Amazon Bedrock Invoke API. There are two ways to select it. The Bedrock setup wizard, which `/setup-bedrock` opens, offers a 1M context option when it pins either model. For a model that you pinned manually, append `[1m]` to the model ID.